Naming a file after its kind had worked every time for a developer building a fleet-maintenance assistant: `agent.md` and `environment.yaml` in his `config/` folder were both recognized. He added `config/vault.yaml` for the container that will hold the agent's credentials and expected the same treatment.

Vaults are the exception. For `ant apply`, the Anthropic CLI command that syncs Claude Managed Agents resources from files (`ant` 2.18.0 or later), a filename never makes a file a vault. Filenames that lead with `agent`, `environment`, `memory_store` or `deployment` are recognized, but a vault file outside the `vaults/` directory needs `type: vault`:

```yaml
# config/vault.yaml
type: vault
display_name: Fleet tools
```

His other option is to move the file directly into `vaults/`, where its location identifies it. Either way, the file describes only the container and never a credential.